After a TV segment, a greeting-card startup's verse generator runs into the company-wide request ceiling. The developer wants one script that lifts the ceiling for everyone and shrinks the staging area's share.

The Rate Limits API, part of Claude Platform's Admin API, covers only the second half of that plan. It reads organization-level limits but can't change them. Higher organization limits have to be requested through a separate process.

Workspace limits are writable. The Set Workspace Rate Limits endpoint sets or clears a workspace's overrides, the values that it stores in place of the organization's, for one rate limit group per request:

```
POST /v1/organizations/workspaces/{workspace_id}/rate_limits/{rate_limit_id}
```

Trimming staging on both a model group and the batch group therefore takes two requests. The call needs Admin API credentials, and keys scoped to a single workspace don't work. Setting workspace rate limits is not available on Claude Platform on AWS.